**The `ANTHROPIC_API_KEY` form of Claude Code's cloud-session denial**

One policy denial names the API key in use:

```text
Cloud sessions are disabled by your organization's policy. This session is using ANTHROPIC_API_KEY, so Claude Code checked the policy for the organization that key belongs to. Cloud sessions use your claude.ai login.
```

Claude Code prints it when you start, resume, or message a cloud session from your shell, for instance with `--cloud` or `--teleport`. Before v2.1.296, this case produced the form that tells you to contact your organization admin.